The escalation-flagger skill in Anthropic's claude-for-legal commercial-legal plugin tells Claude not to suppress an escalation on the worry that over-escalating might train approvers to skim. It classes that worry as an approver-experience problem, which the attorney solves by adjusting thresholds in the team's playbook. The skill is not meant to solve it by making its own subjective call on a contract term it is uncertain about.